Anyone looking for the supplier signal in Claude for Manufacturing finds it on the Supply Chain page; the Quality Register shows just the flag. The register is equally spare about documents: identifiers plus a one-line summary stand in for the nonconformance report and the 8D corrective action report, with the internal cost data and the redacted customer pack both kept out. The principle, that a row holds references and never content, is an instruction to Claude in the plugin's `root-cause-capa` skill.